**Appending changes to `messages`**

The `messages` parameter offers a way to add an instruction or change the available tools in a Claude API conversation while leaving `system` and `tools` untouched: append the change to it. This matters on models with preserved thinking, such as claude-mythos-5-2, which run a prefix check of earlier thinking blocks against the conversation that produced them. With compaction (beta, `compact-2026-09-04`), thinking in kept turns needs `system` and `tools` to stay the same, and an appended change leaves both as they were.